A script that logs token consumption for each cURL call to the Claude Messages API finds the numbers in the JSON reply itself. One figure covers the input side and another covers the output side, and they sit together in a nested object instead of at the top level. That object is `usage`, so the `jq` paths are `.usage.input_tokens` and `.usage.output_tokens`. With the reply held in `response`:

```bash
echo "$response" | jq -r '.usage.input_tokens'
echo "$response" | jq -r '.usage.output_tokens'
```